**App Privilege Token (OBF) in the Zoom Meeting SDK**

The App Privilege Token, abbreviated OBF, is one of three tokens that authorize a Zoom Meeting SDK app to join meetings outside its own account, which is required beginning March 2, 2026. The zoom-meeting-sdk-windows skill in the partner-built Zoom plugin (anthropics/knowledge-work-plugins) recommends this token for bots. It is passed as `app_privilege_token` in JoinParam. The other two options the skill lists are the ZAK token and the On Behalf Token.